**First advisor call shows zero cache reads. Did I misconfigure something?**

*I set `caching` on the `advisor_20260301` tool, and the first `advisor_message` entry has `cache_read_input_tokens` of 0.*

Look at the later entries instead. With advisor-side caching in the advisor tool (beta, Messages API), `cache_read_input_tokens` becomes non-zero on the second and later `advisor_message` iterations in `usage.iterations`.

The pattern follows from how the advisor model's prompt grows. On its Nth call, the prompt is the (N-1)th call's prompt with one more segment appended, so the prefix stays stable across the conversation. Each call writes a cache entry. The next call reads up to that point and pays only for the delta, the newly appended part.